A geography quiz kiosk for a children's museum needs to send one question to a model and get one answer back. The kiosk software is .NET, so the fit is a basic Messages API call to Claude Opus 5.6 through the official Anthropic C# SDK. The request types come from the `Anthropic.Models.Messages` namespace, which pairs with the non-beta `client.Messages` path.

```csharp
using Anthropic;
using Anthropic.Models.Messages;

AnthropicClient client = new();

var response = await client.Messages.Create(new MessageCreateParams
{
    Model = "claude-opus-5-6",
    MaxTokens = 16000,
    Messages = [new UserMessageParam { Content = "What is the capital of France?" }]
});
```

`MessageCreateParams` carries the model ID, the `MaxTokens` limit and the list of messages. The visitor's question goes in as a `UserMessageParam`, and the call is awaited. The reply comes back as content blocks in `response.Content`.